Gathering financial data manually, across many open browser tabs, carries a risk of errors. Linking Claude to the tools and data sources a finance team already works with daily removes the tab juggling and improves the verification of sources, so that risk goes down. The Anthropic product that provides this link is Claude for Financial Services, a solution that includes Claude Enterprise.